During an on-call shift, Dmitri needs to confirm from his terminal which bot an ID in an alert refers to. He wants a single command, with no script to write.

The Claude API's Get Service Account endpoint returns a service account, a named non-human identity in the organization, and it can be called with curl:

```bash
curl https://api.anthropic.com/v1/organizations/service_accounts/$SERVICE_ACCOUNT_ID \
    -H 'anthropic-version: 2026-10-21' \
    -H "Authorization: Bearer $ANTHROPIC_API_KEY"
```

He sets `SERVICE_ACCOUNT_ID` to the `svac_...` value from the alert. The other variable needs care: although it is named `ANTHROPIC_API_KEY`, the bearer value must be an OAuth access token with the `org:admin` scope, because this endpoint does not accept Admin API keys. Dmitri can get a suitable token from `ant auth login --scope org:admin` or from a workload identity federation rule. A 200 response includes the account's `name`.